**Zoom Video SDK web quick start**

The web quick start in the custom video guide of the partner-built Zoom plugin for Claude imports `ZoomVideo` from `@zoom/videosdk` and creates a client with `ZoomVideo.createClient()`. It initializes the client with `'en-US'` and `'CDN'`, joins a session with a topic, signature, user name and password, fetches the media stream, and then starts video followed by audio.

```javascript
import ZoomVideo from '@zoom/videosdk';

const client = ZoomVideo.createClient();
await client.init('en-US', 'CDN');
await client.join(topic, signature, userName, password);

const stream = client.getMediaStream();
await stream.startVideo();
await stream.startAudio();
```